**Which project tag calls change anything?**

Two kinds of change are possible through the Claude Admin API's project tag endpoints, which are in beta under the header `ce-project-tags-2026-10-09`. Growing a tag key's list of values takes `POST https://api.anthropic.com/v1/organizations/apps/project_tag_keys/{project_tag_key_id}/values`, named Add Project Tag Value. Changing what a project is tagged with takes `POST https://api.anthropic.com/v1/organizations/apps/projects/{claude_project_id}/tags`, named Update Project Tags. The remaining project tag endpoints are `GET` requests that only read.